**Auditing how each Linear team is set up**

An operations manager named Tomasz wants a spreadsheet showing, for each team in his company's Linear workspace, who can see it, whether it uses cycles and triage, and who belongs to it. An older script he inherited reads a field called `private`.

That field is deprecated. The linear-api skill reference in Anthropic's claude-tag-plugins repository says to use `visibility` instead. It lists these settings on a `team` in the Linear GraphQL API: `id`, `key`, `name`, `description`, `icon`, `color`, `visibility`, `cyclesEnabled`, `defaultIssueState` and `triageEnabled`.

```graphql
{ team(id: "ENG") { id key name description icon color visibility cyclesEnabled triageEnabled } }
```

For the people column, Tomasz reads the team's `members` and `memberships` connections. Labels scoped to that one team come from its `labels` connection. Each of these returns its items under `nodes`.